**I only wanted to change effort on a fallback entry, but that model ignored my structured output format. Bug?**

It's expected if you send `server-side-fallback-2026-06-01`. Under that beta of the Claude API's server-side fallback, an `output_config` on a `fallbacks` entry replaces the request's entire object. An entry `output_config` that has no `format` therefore clears the structured outputs format. Include `format` on the entry to keep it.

`server-side-fallback-2026-07-01` combines the two objects field by field, so setting only `effort` leaves the format in place. To clear the format on purpose there, set `output_config` or `format` to `null`:

```json
{"model": "<permitted fallback model ID>", "output_config": {"format": null}}
```

Outside those cases, the format carries over to the fallback model.